**Q: Where does a claude-for-manufacturing quality register row get its approval state and customer list, and what goes in the list if nothing reached a customer?**

Both are required fields of the quality register record, and `ncr-writeup` writes them. `approval_state` is copied from the nonconformance report (NCR) at the time of writing and takes one of three values: `draft`, `approved` or `rejected`. The `customers` field is a list of strings naming the affected customers from containment. When no parts reached a customer, it is an empty list. For an approved NCR with one affected customer, the two fields look like this:

```yaml
customers: ["Example Hydraulics"]
approval_state: approved
```